**Code review question.** A teammate's TypeScript creates a Claude Managed Agents environment, and I can't find `managed-agents-2026-04-01` anywhere in the call. I flagged it as a bug, since this is a beta API. Was I right?

No, the call is fine as written. When an environment (the reusable container template that sessions run in) is created through `client.beta.environments.create`, the SDK supplies `managed-agents-2026-04-01` on its own. This is a complete request:

```ts
const env = await client.beta.environments.create({
  name: "my_env",
  config: {
    type: "cloud",
    networking: { type: "limited", allow_package_managers: true, allow_mcp_servers: true },
  },
});
```

Don't read that as true of every beta method, though. Listing a session's output files with `client.beta.files.list({ scope_id: session.id, betas: ["managed-agents-2026-04-01"] })` names the beta explicitly.